**Q: I have an eval for my Claude app and want to start improving the score. What do I need to decide before the first round?**

Decide what is allowed to change. Hill-climbing means running a fixed eval, reading the failures, changing something and running again, and in the `/claude-api hillclimb` workflow the editable scope is agreed and recorded before that loop starts. The candidate levers are:

- the system prompt
- a specific skill or instruction file that the agent reads
- tool descriptions
- model choice or API parameters (`effort`, `thinking`, `max_tokens`)
- the agent loop or harness code itself
- all of the above, meaning whatever moves the target

Your answer defines what gets edited in each round of the climb.